**Which values do I pull out of a `str_replace` call from Claude's text editor tool?**

Three: the file path, the old text and the new text. They appear in the `input` of the `tool_use` block as `path`, `old_str` and `new_str`:

```json
{
  "type": "tool_use",
  "id": "toolu_01A09q90qw90lq917835lq9",
  "name": "str_replace_based_edit_tool",
  "input": {
    "command": "str_replace",
    "path": "primes.py",
    "old_str": "for num in range(2, limit + 1)",
    "new_str": "for num in range(2, limit + 1):"
  }
}
```

Here your application opens `primes.py` and replaces the loop line with the version that ends in a colon. The `old_str` text must match exactly, including whitespace and indentation. Once the replacement is done, return the result to Claude so the conversation can continue.